Gym members tap a button in a fitness app and get a weekly activity recap that Claude writes from their logged workouts; they never type to the model. The team is now considering a free-form coaching chat, and the developer wants to know whether adding it affects the company's application to Anthropic.

It does. For Enterprise Frontier Safeguards (EFS, in beta), an application in the Verification Portal covers internal use, and coverage of a product for outside people turns on one test. If those people prompt the model and receive open-ended responses, the product is a promptable offering. The recap feature fails that test, so the application covers it, and EFS is set up with one user profile for the whole application. Adding the chat would make a promptable offering, which the application does not cover.